Two values and a cap of 100 define what a Claude Managed Agents (beta) stream accepts when a client requests live previews. The values are `agent.message`, for incremental assistant text, and `agent.thinking`, for a signal that thinking has started. Code that passes some other event type, or that repeats the parameter more than 100 times, breaks those limits. The server then answers with a 400 whose message names `event_deltas`.